A failed parse of Claude's structured output in the PHP SDK leaves you holding `null` or an error array where an object of your schema class was expected. Field access therefore belongs behind an `instanceof` check, which passes only when the model instance came back. Below, `ContactInfo` is the class sent as `outputConfig: ['format' => ContactInfo::class]`, with a `$name` property. The method whose result needs this check is `$message->parsedOutput()`.

```php
$result = $message->parsedOutput();
if ($result instanceof ContactInfo) {
    echo $result->name;
}
```